When a configuration never applied successfully, rejecting it during planning only tells its users about the problem earlier. On that reasoning, the Anthropic Terraform provider tolerates a new error from a validator, `ValidateConfig` or `ModifyPlan`, provided that each rejected plan would already have failed at apply under a provider built from the base branch. Users do pay something, since a previously passing `terraform plan` gate starts failing and the remainder of the workspace waits until the configuration is corrected. The repository's REVIEW.md accepts this and calls the case "An error moved from apply to plan".